**I keep seeing that Anthropic has a "privacy-preserving analysis tool." What does it actually do with conversations? I'm new to this and curious how you can learn anything from chats that way.**

It distills user conversations into high-level usage summaries. A chat might be reduced to a short description such as "troubleshoot code" or "explain economic concepts." Working from summaries like these, the tool enables bottom-up discovery of AI usage patterns, meaning the patterns emerge from the conversations themselves. Anthropic used this tool for the AI Fluency Index, its February 2026 report on how people develop skills for collaborating with AI, where it was applied to 9,830 multi-turn conversations on Claude.ai. No personally identifiable information appears in that analysis.